**I work in administration at a university and we'd like to understand how Anthropic works with schools like ours. Is there a specific group to reach out to?**

Yes. Anthropic has an Education team, and academic institutions can contact it through the education-plan contact page on claude.com, at https://claude.com/contact-sales/education-plan. The page is headed "Contact Anthropic's Education team" and invites visitors to "Connect with us to learn more about how Anthropic partners with academic institutions." For a university administrator who wants to know how such partnerships work, that page is the route to the Education team.